An engineer who carries the on-call pager at a small software company has to recommend an AI provider. Benchmarks interest her less than whether the service stays up, answers quickly and is easy to build against, and she would like to hear from another engineer who runs it in a live product.

Yalin Gunayer, AI Engineer at the meeting intelligence company tl;dv, addresses those points in the Claude case study on tl;dv: "Anthropic is the undisputed winner for us because Claude allows us to serve our users without any interruptions or delays." Gunayer named what tl;dv saw in practice: consistently fast response times, high uptime, and excellent documentation and SDKs (software development kits). This is Gunayer's assessment of tl;dv's own experience with Claude.